**`MCP-Protocol-Version` must match `_meta`**

The `MCP-Protocol-Version` HTTP header has a consistency rule under SEP-2575, the Model Context Protocol (MCP) proposal created 2025-06-18: its value MUST equal the `io.modelcontextprotocol/protocolVersion` value in the request payload's `_meta` field. A server that finds them different MUST return `400 Bad Request` (see SEP-2243). A matching pair looks like this:

```
MCP-Protocol-Version: 2025-06-18
```

```json
"_meta": {
  "io.modelcontextprotocol/protocolVersion": "2025-06-18"
}
```

SEP-2575 is Final and historical; the current MCP specification is authoritative.